Suppose a parent organization verified `example.com` on Monday and added `eu.example.com` on Friday, both in 2027. A trusted device enrolled on Wednesday by a member with an `eu.example.com` address never shows up in the Compliance API Activity Feed, even after Friday. Two rules for activities that belong to a member's account explain the gap: recording begins at the moment of verification with no backfill, and each subdomain has to be verified separately.